Two sessions, created with the user's credentials (`ant auth login` or `ANTHROPIC_API_KEY`), form the demo of Anthropic's `openshell-policy` quickstart. They depend on a gateway with proposals and OCSF JSON on and auto-approval off, plus three services in separate terminals.

```sh
make openshell-settings
make dispatcher    # ../openshell's poller and on-work.sh; dispatcher/hook.sh decides each session's policy
make reviewer      # every proposal: proof first, then the review mode
make audit         # allowed and denied decisions from every sandbox
```

The allowed decisions are the evidence used by promote and shrink, which turn usage into policy diffs. With everything running, the sessions are started by `make demo`.